**Q: I keep sketching out my ideal habit tracker on paper because nothing in the app stores works the way my brain does. Can Claude actually make something like that, or does it only write text?**

Claude can build custom interactive tools directly in a conversation, and trackers, organizers and goal systems are all good fits. Tell Claude two things: what you want to track, organize or build, and how you want it to look and feel. Claude then designs a custom app with the features and feel you described. For your habit tracker, turn the paper sketch into words by listing what gets tracked, which views you want and what style suits you, then send that description as your prompt.